**Sending readable Transcripts and Safety Cases to your bucket**

Your team can read Transcripts and Safety Cases from Enterprise Frontier Safeguards (in beta) because they aren't sealed. Routing them to a customer-owned Google Cloud Storage bucket takes a setting separate from the one for Sealed Safety Data, though one bucket can serve both. With the Admin API, add a second field to the attach request itself, give it type `external`, and reuse the `id` of the External Storage record for the bucket. That field is `inference_data_privacy.transcripts_storage`, which the Claude Console shows as **Safety Case and Transcript storage**.